**Q: I like to know what a plugin exposes before I install it. Which tools does Windsor.ai give Claude for data, actions and connectors?**

The Windsor.ai plugin listing in the Claude marketplace names its tools without describing them, so the grouping below follows the names. Tools named for data, fields and options are `get_data`, `get_fields`, `get_options`, `get_custom_fields` and `create_custom_field`. Two are named for actions: `list_actions` and `execute_action`. The file tool is `upload_files`. Three have connector names: `get_connectors`, `get_connector_authorization_url` and `get_connector_connect_info`. These eleven are part of a longer list that also has tools named for destinations and for the Windsor.ai account.